**Minimum Claude Code version for each model**

Each of these models needs the listed Claude Code version or a later one:

- Opus 4.7: v2.1.111
- Opus 4.8: v2.1.154
- Sonnet 5: v2.1.197
- Opus 5: v2.1.219
- Opus 5.5: v2.1.280
- Sonnet 5.5: v2.1.284

Selecting one of them on an older version produces the 400 error `"thinking.type.enabled" is not supported for this model`. Run `claude update` and restart to reach a supported version.